**Q: What layout does the nonconformance report from Claude for Manufacturing use? I was hoping for something restyled to look nicer than our form.**

The `ncr-writeup` skill writes the nonconformance report (NCR) in the plant's or the customer's controlled template, which the `onboarding` skill captures during setup. The report covers identification, the requirement cited, the condition found with measurements, the affected quantity with its reasoning, and the disposition-pending flag.

Restyling is off the table, since the plugin's rule is that "a controlled document is never house-styled." The skill's reason is that an NCR has a contractual shape, and restyling it "would make it wrong, not nicer."